**Retrospective: a week of latency work that changed nothing**

*Goal.* Our support-ticket classifier calls the Claude API, and we wanted to shorten its latency, meaning the time a user waits for a finished task. We ran the claude-api skill's `/claude-api latency-optimize` workflow on three ideas: caching, streaming and tighter limits.

*Starting assumption.* We had expected to ship all three on reputation alone. The workflow does not accept that. Workloads differ, so each technique, these three included, earns the word "win" only when two things are shown on the workload in question: the project's eval (its quality test) confirms that quality held, and a measurement confirms that the wait fell.

*Method.* Because the trial settings were only being measured, they sat behind a flag; a test runner would have been the other permitted home for them. Last month's dashboard figure was ruled out as a baseline, since latency moves with traffic load and time of day. Each idea was instead timed beside the current setup in a single run, over the same tickets, from the same client.

*Findings.*

- Caching: quality held, but the gap between baseline and change was inside the noise. The verdict was "can't tell".
- Streaming: quality held, and the gap was again inside the noise. The verdict was "can't tell".
- Tighter limits: the wait fell, but the eval score dropped, so this was not a win.

*Outcome.* The final message read "no changes recommended". The workflow treats that statement as a result in its own right, exactly as it treats "can't tell", and we closed the ticket with it. These findings describe our classifier only; another application would need its own eval and its own run.